An adviser to a software founder who is weighing a sale gets asked what buyers have paid for similar companies. He wants earlier deals from the same niche, and he wants no guesses among them.

S&P Global's tear-sheet skill, published in the GitHub repository anthropics/financial-services, covers this in the Comparable Sector Transactions table of its Investment Banking / M&A tear sheet, data permitting. The columns are Date, Target, Acquirer, EV ($M), EV/Rev and EV/EBITDA, where EV is enterprise value. The search uses the company's specific industry, for example "cloud infrastructure software M&A" rather than "technology M&A". If the user specified comps (comparable companies), it also looks for transactions involving them.

Where the tools lack the data, the sheet states "Comparable transaction data not available from data source." The skill forbids fabricating precedent multiples, meaning the valuation ratios of those earlier deals.